**The breaking change between 0.9.0 and the next TypeScript AWS package release**

Support for a new API version, 2026-10-21, reached Anthropic's TypeScript package for AWS with a breaking-change label attached. It arrived on 2026-10-21, one day after version 0.9.0, so a project upgrading past 0.9.0 crosses that breaking change. The release that carried it was version 1.0.0 of the AWS SDK package in the `anthropic-sdk-typescript` repository.